To draw a tree of who delegated to whom in a warehouse-planning app, a developer has been guessing from agent names which worker is the lead and which belong to a batch job. Claude Managed Agents (beta) supplies this directly. Each agent in a multiagent session runs in a thread, described by a `SessionThread` object.

The object carries `id`, `status`, `agent`, `parent_thread_id`, `workflow_run_id`, `archived_at`, and optional `stats` and `usage`. The status is `running`, `idle`, `rescheduling` or `terminated`. For the root of the tree, look for a null `parent_thread_id`: that is the primary thread, the coordinator's, and `GET /v1/sessions/{sid}/threads` includes it in the list. For grouping, use `workflow_run_id`, which is null except on threads of a workflow run, the job an agent starts for work with many pieces. The display should also cope with missing `stats` or `usage`.